**Q: We log each command from Claude's bash tool once it returns. The ones that freeze the shell never show up. How should we structure this?**

Write the first record before execution. For an audit trail on the Claude API bash tool, send all commands through one wrapper that logs the command up front and the output after completion. A command that hangs or breaks the session has then already been recorded. In Python, with `session` as your persistent bash session object:

```python
import logging

logging.basicConfig(level=logging.INFO, format="%(asctime)s %(message)s")


def execute_and_log(session, command):
    logging.info("command=%r", command)
    output = session.execute_command(command)
    logging.info("output=%r", output[:200])
    return output
```

The slice `output[:200]` limits the second record to the first 200 characters of the output.